Before trusting a tool with a supplier's paperwork, a legal operations manager named Dariel asks what order the review follows. The vendor-ai-review skill in Anthropic's ai-governance-legal plugin (claude-for-legal repository) lays out numbered steps. Once Claude has loaded the team's practice profile, the file holding its governance positions, it confirms what kind of document it has: an AI addendum, the AI provisions of a main agreement, or terms of service. A term-by-term review comes next. If a DPA, the agreement that governs data protection obligations, exists but no AI addendum does, Claude runs an AI addendum gap check. It then compares the vendor's terms with the team's AI policy for consistency, using the same profile file. Dariel's supplier sent a DPA without an AI addendum, so the gap check would apply.